Locking a closed period, starting a balance calculation and starting a net gain or loss calculation are crypto bookkeeping tasks that Claude can perform for a user. The same goes for generating token and account reports and for triggering the sync to the user's accounting platform. These actions reach Claude through the connector for Breezing, crypto accounting software that books journals to Xero, QuickBooks Online and Bexio.